# How to name Claude Code sessions for parallel work

Claude Code saves each conversation as a session. A descriptive name makes a session easy to spot in the session picker (the interactive list of saved sessions) and lets you resume it by name. The benefit is greatest when several tasks are in progress at once.

**Name it at launch.** Pass `-n` when you start the CLI:

```bash
claude -n auth-refactor
```

**Name it midway.** Inside the session, run the following command. The name then shows on the prompt bar as well.

```text
/rename auth-refactor
```

**Name it from the list.** Open the picker, highlight the session, and press `Ctrl+R`.

**Name it from claude.ai or the Claude app.** Rename a Remote Control session there, and Claude Code gives it the same name in the CLI. This route needs Claude Code v2.1.221 or later.

**Name it in the desktop app.** The desktop app can rename a session too.

**Let a plan supply the title.** If you haven't named the session, accepting a plan in plan mode gives it a generated title based on that plan, which takes the place of the title generated earlier. A name that you chose yourself is left alone. Either generated title can be passed to `claude --resume` or `/resume`, where it resolves just as your own name would.

## Getting back

After naming a session through one of the CLI routes or from claude.ai, return to it from a shell with `claude --resume auth-refactor`, or from inside another session with `/resume auth-refactor`. A desktop-app session is the exception, because you resume it in the desktop app.